When a homeowner taps "Estimate my repair" in a contractor-matching app, the backend has to start an agent that was set up last week. This is the runtime half of Claude Managed Agents, used for conversational and Outcome shapes on every invocation.

The Python code loads the agent and environment IDs from config or env vars, then creates a session, which is one run:

```python
sessions.create(
    agent=AGENT_ID,
    environment_id=ENV_ID,
    async_tools={"type": "enabled"},
    resources=[...],
    vault_ids=[...],
)
```

Order matters next: open the event stream first, then send the kickoff. The loop breaks on `session.status_terminated`, or on `session.status_idle` with any `stop_reason` other than `requires_action`. One of those reasons, `budget_reached`, is not terminal, and only a budget change or removal resumes the session. No `agents.create()` call belongs in this code.